Easy rollback is the purpose of committing each phase separately when an SAPUI5 or OpenUI5 application goes through a five-phase modernization. Issues that still need manual attention are documented in a final report. Both the per-phase commits and the report are features of the workflow in UI5 Modernization, a plugin listed in the claude.com plugin marketplace.